The list of tiers that an organization has no seats on, in Claude for government, includes any seat tier whose allocation for that organization has been set to 0 on the Seats page of the tenant admin portal. The organization's owners can still see such a tier there, although the organization can't place people on it without holding seats.